A difference found while proving that modernized code matches the legacy code has to be accepted by a human, and the acceptance applies input by input, once for each. The tool never accepts it. This rule appears under the heading "People decide what only they can" in the 1.0.0 changelog of code-modernization, Anthropic's Claude Code plugin in the anthropics/claude-plugins-official repository.